Pointing Claude Desktop on 3P at a VPC endpoint on Amazon's host, for Amazon Bedrock or Amazon Bedrock Mantle, counts as using the provider's own host. So does a Private Service Connect name on Google's host for Google Cloud's Agent Platform. With such a base URL, version 19.56994.0 and later load MCP tool schemas on demand through MCP tool search and leave Claude Code's experimental beta features enabled by default. Older versions start with both disabled.